**Seven guides on Claude's capabilities**

Classifying, summarizing, writing SQL from natural language, building knowledge graphs and enforcing content policies each have a guide of their own, while retrieval-augmented generation has two. Their titles are Classification with Claude, Summarization with Claude, Text-to-SQL with Claude, Knowledge Graph Construction with Claude, Content Policy Enforcement with Claude, Retrieval Augmented Generation with Claude, and Retrieval Augmented Generation with Contextual Embeddings. Together these seven form the list of Capabilities guides in the Claude Cookbooks, the GitHub repository anthropics/claude-cookbooks.